Skill content scanning, the automated security check that Claude Enterprise organizations can enable for claude.ai and Claude Cowork, doesn't cover the Claude API. Skills uploaded through the Skills API (`/v1/skills`) aren't scanned, and that includes uploads made from the Claude Console. For API deployments of Agent Skills, rely on the manual review checklist and on version pinning.